`cma-server-admin mint-key` creates a new environment key in self-hosted Claude Managed Agents, the kind of key that workers authenticate with. After a database restore, use it when a key that you created for your own workers is missing, which happens to keys created after the backup. Pass the environment's ID as `-env` and pipe in your API key:

```bash
echo "$ANTHROPIC_API_KEY" | ./cma-server-admin mint-key \
  -base-url http://127.0.0.1:8400 -env env_01595EKxaaTTGwwY3kyXdtbs -key-file -
```

Give the new key to those workers.